Box-office staff, a scheduling script and two engineers at a regional theater group all reach the same agent server with one credential. The engineers want each caller to show up as itself, but they worry that the change will break the provisioning script that uses the old credential.

A self-hosted Claude Managed Agents server accepts one shared key by default, the server API key. Single sign-on adds a second way in: each person or service calls the server with a token from the group's OpenID Connect (OIDC) identity provider, and the server assigns a role from the groups in that token.

The provisioning script keeps running. Enabling single sign-on leaves the server API key valid as an administrator credential, with the same access as the `admin` role. Anyone who still holds the key can therefore see and change everything.